Ravi is building an internal admin screen in Go. When a manager clicks a colleague's name, the screen should load that person's record from the company's Anthropic organization, and a save button should write changes back. His first attempt failed to compile because he passed an extra options argument to the lookup.

The beta service `client.Beta.Organization.Users` in the Anthropic Go SDK handles both steps. `Get` takes only a context and the user ID, with no params struct, and calls GET /v1/organizations/users/{user_id}. `Update` adds an `anthropic.BetaOrganizationUserUpdateParams` value and calls POST, not PUT or PATCH, on the same path. Each returns `(*anthropic.BetaOrganizationUser, error)`, so one rendering function serves both results.

```go
user, err := client.Beta.Organization.Users.Get(ctx, userID)

// body is an anthropic.BetaOrganizationUserUpdateParams
updated, err := client.Beta.Organization.Users.Update(ctx, userID, body)
```